**Q: My lead says mid-session tweaks on Claude Opus 5.5 cost about the same whichever way we send them. True?**

No, the method changed the price a lot in Anthropic's October 2026 measurement. It used a Messages API conversation of about 101,000 tokens held in the 5-minute prompt cache and priced the prompt side of one request at list prices. On Claude Opus 5.5, editing the system prompt cost $0.50 and changing effort at the top level cost $0.41. Sending a mid-conversation system message or a per-message effort change cost $0.020, because those requests read the cached conversation. There is a further risk with the system prompt edit: on the Claude API it can get a 400 error if the request returns an earlier thinking block.